**Telling when a Bedrock memory store was made, changed or archived**

To check whether an Amazon Bedrock memory store (a named container for agent memories) has been archived, look for a non-null `archived_at`, since null means archiving hasn't happened. The moment of creation is recorded in `created_at`. The most recent change is recorded in `updated_at`, with one detail to remember: the first archiving of the store also sets this value, but only that first one does. These read-only Strings come from `anthropic_beta_bedrock_memory_store`, a data source in the public beta Anthropic Terraform provider.